A flower wholesaler prototyped its Claude-to-greenhouse link on Kubernetes with Helm, then rebuilt it on one Linux host with Docker Compose. The developer assumes certificates will keep refreshing themselves as before.

That assumption breaks on the move. In a Claude Enterprise MCP tunnel, the server certificate identifies your proxy to Anthropic, and a certificate authority (CA) signs it. When the tunnel stack's setup component creates them, the server certificate lasts 90 days and the CA lasts 5 years.

Upkeep depends on the deployment. The Helm chart schedules renewal of the server certificate, whereas on Docker Compose you schedule renewal yourself. The wholesaler's developer must now add that schedule, since requests fail when the server certificate expires. Replacing the CA is also your job, and it takes a new setup token from an Owner or Primary Owner.